**Q: New to this. Can I list only the user profiles that have a certain enforcement status using Anthropic's Java SDK? And what else is on those profiles?**

Yes. Version 3.18.0 of the Anthropic Java SDK, released on 2026-12-07, added a filter on enforcement status when listing beta user profiles. The same release added these to the beta user profiles resource:

- the fields `policy_attestations`, `programs`, `enforcement_status` and `enforcement_actions`
- eligibility list methods for list, retrieve and download
- typed errors for the eligibility list methods

One condition applies to `policy_attestations`: reading or writing it takes the beta value `platform-efs-attestation-2026-11-05`. The eligibility list methods send that value themselves.